An operations lead at a small lending startup has two jobs waiting. A new borrower needs a link to start an identity check, and a manager wants the current picture on another customer's transactions. He would like to ask for both in ordinary sentences.

According to its Claude marketplace listing, the Sumsub integration supports this. Once connected to a Sumsub account, it lets users onboard applicants, generate verification links, and pull live data, all in plain language. The listing names five kinds of live data: identities, businesses, transactions, AML (anti-money-laundering) screening cases and fraud networks. He could write to Claude, "Onboard this borrower as an applicant and generate a verification link," and follow with, "Pull the transactions for our other customer." The first request uses the onboarding side of the integration, and the second uses its data side.